"My other organization isn't on the approval page," a customer reports. If they are still linked to your app, that is expected: the page offers just the Claude organization that holds the current link. End that link first, either by unlinking them yourself or by relying on an unlink that they already made on their Linked platforms page. Follow with a new approval that reuses their user profile and scope. This unlink-and-relink sequence is how Linked billing, in the Claude Platform OAuth beta, moves a customer to another organization.